**Q: I'm new to reading QuickBooks exports. How do I tell when something happened, what kind of entry it is, and whether the money came in or went out?**

The QuickBooks reference of the month-end-prep skill, in Anthropic's small-business plugin (anthropics/knowledge-work-plugins), names three fields of the transaction register (the month's line-item list) that answer those questions.

`TxnDate` holds the transaction date, which is not the posting date. `TxnType` says what kind of transaction the row is: Invoice, Payment, Expense, Deposit and so on. `Amount` shows direction through its sign, with positive meaning income and negative meaning expense.

That sign convention comes with a qualifier. According to the reference, it holds "in most QB exports," so it is not stated for every export.